**Q: I came across something called Leadfeeder in the Claude marketplace. What is it?**

Leadfeeder is a connector listed in the Claude marketplace on claude.com, which means it is a service you can add to Claude and then work with in conversation. Its tagline is "Find, enrich, and act on the companies on your site". According to the listing, Leadfeeder shows you two things: which companies are visiting your website, and how well each of them fits your ideal customer. The subject is therefore your own site's business visitors, judged against the kind of customer you want. The marketplace page carries an "Add to Claude" button for connecting it.